**200K-token context window (earlier Claude models)**

The 200K-token context window is the cap on earlier Claude models, according to the Claude Cookbook's guide to context engineering, published March 20, 2026. The context window holds everything the model processes on a turn: user messages, tool results and the model's own reasoning. On these models the limit acts as a hard wall. Once an agent's context exceeds it, the API rejects the next request. An agent with no context management then stops in the middle of its task and cannot continue past that point.